**My Claude Platform MCP tunnel isn't working and I have no idea where to begin. Is there a sensible order for checking things?**

Yes. With MCP tunnels (research preview on Claude Platform), a request can break at any of three layers, and you should work through them in this sequence:

1. The outbound connection from your environment to the tunnel edge.
2. The inner TLS session that runs from Anthropic to your proxy.
3. Routing and IP validation from the proxy toward the upstream MCP server, meaning the server that the proxy forwards to.

For the first layer, start with the cloudflared logs. At the second, the proxy logs `tls handshake failed` when Anthropic rejects its certificate. At the third, look for proxy messages such as `no route for host`.